**Q: Zoom Virtual Agent Android samples: how are bridge commands routed?**

Through `commonHandler`. The Android reference map in the Zoom plugin's virtual-agent skill, a partner-built plugin in Anthropic's knowledge-work-plugins repository on GitHub, notes that bridge command routing in the observed samples centers around `commonHandler` JSON payloads. The bridge here is the connection between the JavaScript layer and the native Android layer, and JSON is the format those routed commands take. The map lists this under the patterns it observed in the samples, and it adds that the Java and Kotlin samples share one bridge contract. For the details of events passing across that bridge, the map points to Zoom's JavaScript events page at https://developers.zoom.us/docs/virtual-agent/android/javascript-events/.